**I'm already signed in to the `ant` CLI for my workspace. Isn't that enough to manage the whole organization from the terminal?**

No. A usual `ant auth login` sign-in works in one workspace. Managing the organization with the CLI's organization commands for the Admin API calls for an admin sign-in, which carries the `org:admin` scope. Two requirements apply:

- You need the latest version of `ant`.
- You need the admin role to sign in with the `org:admin` scope.

Once signed in that way, you can run organization commands, such as this one, which lists your organization's members:

```bash
ant organization:users list
```

Take care while that sign-in is in use, because an admin sign-in can make changes across your organization.